**`safeParse`, pydantic and strict `JSON.parse` for eager tool input**

These are the checks a developer applies when no validating tool-runner helper is involved and a Claude API tool uses `eager_input_streaming` (unbuffered, unvalidated input). A manual loop in TypeScript tests each `tool_use` block with a schema:

```typescript
const result = schema.safeParse(block.input);
```

The Python counterpart is a pydantic model or explicit type checks. A schema failure is handled exactly as invalid JSON would be. Raw SSE (server-sent events) and cURL clients have one more step: strictly `JSON.parse` the accumulated fragments first, then validate the result.